**Q: I've got a feature and a bug fix on two branches. How do I have Claude Code working on both at once?**

Use git worktrees. A worktree is a separate directory for an individual branch, and Claude Code sessions are tied to directories. With one worktree for the feature branch and another for the bug fix branch, you can run a Claude session in each directory in parallel.

Switching branches within one session doesn't give you this. Claude sees only the current branch's files, and the conversation history stays the same across the switch. Note that the `/resume` picker lists sessions from the current worktree by default, with keyboard shortcuts that widen the list to other worktrees.